**Q: When does the clock start on a Claude prompt cache entry, at request time or after the last token?**

At request time. The lifetime is measured from the start of the request that writes or reads the cache entry, and the end of that request's response plays no part. Time that Claude spends generating output therefore uses up the lifetime.

With the default 5-minute cache, long responses shrink your window considerably. A response that takes 4 minutes to stream leaves roughly 1 minute after it completes, and a follow-up request reusing the same cached prefix must start within that time. When budgeting the gap between calls, subtract generation time from the 5 minutes. A 1-hour cache duration is available at additional cost if the default is too short.